**Getting this 400: `a request with a running or late result needs an entry for the wait tool`. Fix?**

Add the wait tool to `tools`. The Claude Messages API returns this error when `messages` contain a running result or a late result and `tools` has no entry for the wait tool. A running result is a `tool_result` with `status: "running"`; a late result follows an earlier result of the same call. One of either is enough to require the entry.

Two cases need extra work. A custom tool named `wait` doesn't count, so first rename it and its earlier calls in `messages`. On a message thread, a continue request can't send `tools`, so replay the conversation in a new create request that declares the wait tool.